**Allowed values and descriptions in Go struct tags**

*I want one field limited to two choices and another with a longer explanation. Must everything be squeezed into a single tag? This is for the tool runner in the Claude Go SDK.*

No. For the tool runner (beta), each field of the handler's input struct gets a `json:"..."` tag for its name and a `jsonschema:` tag for details such as `required`, `description=...` and one `enum=` entry per allowed value. A description can also live in its own `jsonschema_description:"..."` tag, which Anthropic's example uses for `Location`:

```go
type GetWeatherInput struct {
	Location string `json:"location" jsonschema:"required" jsonschema_description:"The city and state, for example, San Francisco, CA"`
	Unit     string `json:"unit,omitempty" jsonschema:"enum=celsius,enum=fahrenheit,description=Temperature unit"`
}
```

A short required field fits in one tag: `jsonschema:"required,description=First number"`.